**Q: Someone left our team abruptly and I wondered whether this could be scripted: can the Anthropic TypeScript SDK sign an organization member out of everything?**

Yes. Version 1.6.0 of the Anthropic TypeScript SDK, released on 2026-11-05, added support for signing organization members out everywhere. Make sure your script runs on 1.6.0 or later.

The other two features in 1.6.0 concerned errors. The release added an error code for ramp limit errors, and it added error codes for External Key validation failures. Code that works with External Keys can handle those validation failures by their codes from this version on.